**What does the closing block in matter.md look like?**

The matter-close skill in the litigation-legal plugin of Anthropic's claude-for-legal repository gives Claude a short template to append to `matter.md`, the file that holds a matter's intake context:

```markdown
---

## Closed [YYYY-MM-DD]

[Resolution summary in one paragraph. Pointer to the final history entry for detail.]
```

It has four parts. A `---` divider separates the block from what came before, and a `## Closed` heading carries the date in year-month-day form. Below the heading comes a single paragraph that summarizes the resolution, along with a pointer to the final history entry. That entry, which the skill appends to the matter's `history.md` file, is where a reader finds the detail, such as final cost and lessons.